**My process exits right after the webhook response**

*Our handler for a self-hosted Claude Managed Agents worker replies to `session.status_run_started`, and then the process shuts down. To avoid losing work, should I just hold the response until the queue is empty?*

No. Holding the response is the thing to avoid, because a session run lasts longer than the webhook delivery timeout. Never `await` the drain (the loop that empties the work queue and services each item) inside the HTTP handler. Acknowledge the delivery, and launch the drain in the background: `asyncio.create_task` in Python, a detached promise in TypeScript, or a goroutine off `context.Background()` in Go. The shutdown is the part to fix. Your process has to stay alive until the background drain finishes, even though the response has already gone out.